`$ref`, `$defs`, and `definitions` are supported in Claude structured outputs schemas, together with `required`, `default` on any supported type, and the seven basic types: object, array, string, integer, number, boolean, and null. Two uses of references return a 400 error: an external `$ref` such as `'$ref': 'http://...'`, and a recursive schema built with `$defs` or `definitions`. Certain rules differ on Claude 5.5 and earlier models. This schema uses a local reference:

```json
{
  "type": "object",
  "properties": {
    "origin": { "$ref": "#/$defs/city" },
    "express": { "type": "boolean", "default": false }
  },
  "required": ["origin"],
  "additionalProperties": false,
  "$defs": { "city": { "type": "string" } }
}
```